"Do the chatbots mention us at all?" the founder of a hiking boot company asks his brand lead. Customers keep saying they asked an assistant for recommendations, and nobody on the team knows how the company shows up in those answers.

The brand lead can turn to Botify MCP, a plugin in the Claude marketplace that brings a user's Botify search data into Claude. According to its listing, users can use Botify's AI Visibility to see how four AI products cite their brand: ChatGPT, Gemini, Perplexity and Google AI Mode. The listing's wording is "Use AI Visibility to see how ChatGPT, Gemini, Perplexity, and Google AI Mode cite your brand."

That matches the founder's question, since it concerns citations of the brand in those products. The brand lead adds the plugin with the "Add to Claude" link at https://claude.com/marketplace/plugins/botify-mcp.